**What tools does the MindMeister MCP server expose for working with maps themselves?**

The MindMeister MCP server, which connects a MindMeister workspace to an AI assistant such as Claude, has eight tools whose names begin with `mm_maps_`:

```
mm_maps_create
mm_maps_create_from_template
mm_maps_delete
mm_maps_duplicate
mm_maps_export
mm_maps_get
mm_maps_list
mm_maps_move
```

Going by their names, they cover creating a map (from scratch or from a template), deleting, duplicating, exporting, fetching, listing and moving maps. Outside that group, the server also has a tool named `mm_changes_apply`. Separate tools exist for folders, attachments, images, share links and collaborators.